**Q: Both Google Cloud and Microsoft Foundry make me choose between two variants. When does that choice cost me models for task budgets?**

Only on Foundry. For task budgets (beta), the advisory token allowance for an agentic loop on the Messages API, Claude Models on Google Cloud lists the same 14 models whether Anthropic managed or Google managed.

Microsoft Foundry (hosted on Anthropic) lists those 14 too, but Microsoft Foundry (hosted on Azure) lists six. Eight are absent there:

- Claude Fable 5.2, Fable 5.1 and Fable 5
- Claude Mythos 5.2, Mythos 5.1 and Mythos 5
- Claude Opus 5.6
- Claude Opus 4.7

What remains on the Azure hosting is Claude Opus 5.5, Opus 5, Opus 4.8, Sonnet 5.6, Sonnet 5.5 and Haiku 5.5.